Adspirer Retail Media Ads, a Claude marketplace plugin for retail advertising on Amazon Ads and Walmart Connect, takes on several keyword and targeting tasks, according to its listing. It handles keyword research and match types. It harvests converting search terms from the search term report, and it prunes the negative keywords and ASINs that are draining budget. The plugin also builds product and category targeting.